A dietitian updating a patient handout relies on one key study. She recalls hearing that a paper in this area was pulled by its journal, and she wants to find out whether it was the one she cites.

The `checkRetraction` tool in Scholar Sidekick, an MCP plugin in the Claude marketplace, addresses this question. It surfaces three kinds of notice: retractions, corrections and expressions of concern. Its data comes from Crossref / Retraction Watch. Because it covers more than outright retractions, it can also show that a paper was corrected or that a concern was published about it.

`checkRetraction` is a single-citation check, unlike the plugin's resolve, format and export tools, which accept batches. If the handout cites several studies, each one is checked separately.